Keeping identities out of a trial database means replacing them with unique subject ID numbers, such as "001-001", and excluding names, addresses, medical record numbers and birth dates, with only age recorded. The key connecting IDs to people, the site master log, is locked away separately. Paper files stay in locked cabinets, electronic files on encrypted and password-protected servers, and routine encrypted transfers to the sponsor carry no Protected Health Information (PHI). These measures are set out in Section 10.3 of the clinical-trial-protocol skill in Anthropic's anthropics/life-sciences repository.